`metadata.version` holds the constant `1.6.0` on each event that you map from an Anthropic Compliance API Security posture activity. No activity field feeds it. The value states which release of the Open Cybersecurity Schema Framework (OCSF), an open schema for security events, the mapping was written for. Validating against any other OCSF release requires checking the mapped attributes against that release.

```json
{
  "metadata": {
    "version": "1.6.0"
  }
}
```